Every release day, the only engineer at a small bakery-delivery startup loses time switching windows. One task concerns the database, another a customer's login account, a third the server-side code, and then come the website settings and the stored files. He would like to handle all of these while staying in his coding setup.

Because his backend is on Google Firebase, the Firebase plugin for Claude Code covers this list. According to its listing in the Claude plugin marketplace, the plugin lets developers work with Firestore databases, manage authentication users, deploy cloud functions, configure hosting and access storage, all without leaving their development environment. It does so by connecting Claude Code directly to Firebase. After installing it, he can type a request such as "Deploy my Firebase hosting configuration" in Claude Code.